**Q: Can someone show me an actual tier config for the Claude monitoring loop? And would it need rewriting for a production metric?**

This is the example bands.yaml for CI test failure rate from Claude Academy's AI-native SDLC playbook:

```yaml
metric: ci_test_failure_rate
baseline: rolling_30d
rules: western_electric
tiers:
  1sigma: { action: log }
  2sigma: { action: diagnose,
            tools: "Read,Grep,Bash(gh run view *)" }
  3sigma: { action: propose,
            routes: [pull_request, runbook:rollback-deploy] }
```

The tier names count standard deviations above the mean. The first only logs, the second gives Claude read-only tools for diagnosis, and the third limits it to a pull request or the pre-approved rollback runbook.

The playbook's production example reuses the file and changes only the first line, to `metric: status_5xx_rate`, the rate of 5xx errors on an insurer's claim status endpoint.